**A button that does nothing in a separate window**

An accountant has a Claude Desktop chat open in its own window and clicks the enlarge button on an expense table. Nothing happens. The developer, Freya, always shows that button.

The table is an MCP App view, one rendered instance of the app's UI. A mode that a view requests with `requestDisplayMode` must be in `hostContext.availableDisplayModes`, or Claude refuses the request. Claude lists `inline` and `fullscreen` there, but it lists only `inline` where views can't leave the conversation, such as a chat in its own Claude Desktop window.

Freya checks the list before showing her own button, in TypeScript with the MCP Apps SDK:

```ts
const context = app.getHostContext();
const canExpand = context?.availableDisplayModes?.includes("fullscreen") ?? false;
expandButton.hidden = !canExpand || context?.displayMode === "fullscreen";
```